**Code Review: Porting a cURL Script to Claude Models on Google Cloud (Google managed)**

A teammate moved a cURL script from the Claude API's Messages API to Claude Models on Google Cloud (Google managed), which Google runs inside Agent Platform. The script kept its version in a header and sent this body to call Claude Opus 5.6:

```json
{
  "model": "claude-opus-5-6",
  "max_tokens": 1024,
  "messages": [{"role": "user", "content": "Hey Claude!"}]
}
```

**Comment 1: remove `model` from the body.** Requests here are almost the same as Messages API requests, with two main differences. The first is that the endpoint URL identifies the model, so a cURL body omits the field.

**Comment 2: move the version.** The second difference is that `anthropic_version` belongs in the body and not in a header. Its value is either `vertex-2023-10-16` or the API version `2026-10-21`. The corrected body reads:

```json
{
  "anthropic_version": "vertex-2023-10-16",
  "max_tokens": 1024,
  "messages": [{"role": "user", "content": "Hey Claude!"}]
}
```

**Comment 3: check the end of the URL.** This request does not stream, so its Agent Platform endpoint URL should finish with `:rawPredict`. If a streaming variant is added later, that one needs `:streamRawPredict`.

**Comment 4: note where the token comes from.** The script can get its token from `gcloud auth print-access-token`. Since that command relies on the gcloud CLI's own login, the setup notes should tell people to sign in beforehand with either `gcloud auth login` or `gcloud init`:

```bash
gcloud auth login
gcloud auth print-access-token
```